**What does the audit-xls skill in Anthropic's financial-services repo do, and how do I set it off?**

The audit-xls skill checks a spreadsheet for formula accuracy, errors and common mistakes. It ships inside the earnings-reviewer agent plugin in Anthropic's GitHub repository anthropics/financial-services. Its description lists the phrases that trigger it, which are things an analyst would plausibly type: "audit this sheet", "check my formulas", "find formula errors", "QA this spreadsheet", "sanity check this", "debug model", "model check", "model won't balance", "something's off in my model" and "model review". How deep the audit goes depends on the scope, which ranges from quick formula checks on a selected range up to a full integrity audit of a financial model.